All model traffic at Mei-Lin's game studio is supposed to pass through an in-house gateway. She entered the gateway on the **Connection** page of the Enterprise Admin Console, which administers Claude Code in the terminal and in VS Code for developers signed in to the organization. Now she wants to know whether a gameplay programmer's terminal really sends requests there.

The programmer starts `claude` and runs `/status`, and Mei-Lin checks two things. First, the row named **Anthropic base URL** should show her gateway's address. For a gateway connection, that is the row to read, even though its name mentions Anthropic. Second, no row in the output should say that the connection `isn't used`. If that wording does appear in the **Managed settings (remote)** row, that row also names the cause, which tells her where to start fixing.